Before changing a recipe-moderation agent, its developer wants to rerun Anthropic's test of history-shrinking features and needs to know at what prompt sizes they kicked in.

Anthropic tested two such Claude Platform features, context editing and compaction, on Claude Sonnet 5, with thresholds that differed by job. Context editing kept the three most recent tool uses on both jobs. On the 20-issue triage job, it cleared at least 2,000 tokens once the prompt passed 20,000 tokens. On the long variant, it cleared at least 40,000 once the prompt passed 50,000. Compaction triggered at 50,000 input tokens on the 20-issue job and at 80,000 on the long one.

To mirror the test, the developer turns on prompt caching and input trimming, adds one lever at a time, and averages three runs per setting. These thresholds are the values Anthropic chose for that measurement.